**Worked example: a project manager's session with the Smartling plugin**

The Smartling plugin in the Claude marketplace connects an AI assistant to Smartling, a translation management platform. It is aimed at localization managers, project managers and engineers who already use Smartling and want quick answers or bulk actions while staying in their assistant. This illustrative session follows one project manager through the plugin's listed capabilities.

1. **Check a job.** She starts by asking for the status of a translation job. Monitoring jobs and reviewing their history are both supported, so she also looks back at what has happened on the job.

2. **Adjust the content.** Some content belongs in the job and some does not. The plugin lets her add the first and remove the second, and then authorize the work. Had no job existed, she could have created one.

3. **Find the strings in question.** She searches for strings across her projects, reviews the results and tags the ones that need attention.

4. **Verify the wording.** One term looks wrong, so she consults the glossary. Style guides, translation memory and linguistic packages are available for lookup too, for checking terminology and brand voice.

5. **Log the problem.** She raises an issue on the string. The plugin supports raising, tracking and resolving string issues and quality questions between reviewers and linguists, so she can follow this one until it is resolved.